"Ground truth not reachable by the model" is a grader design check in the audit checklist of Anthropic's eval-audit-and-sweep skill. It requires that an eval's expected answers sit nowhere the model under test can read them. The checklist names five places: a file in the agent's sandbox, a repo the agent has checked out, commit history left over from task construction, a grader prompt the agent can see, and the web if the agent has a web-search tool (unless that is the point of the task). It treats this as distinct from label leakage in the task text.